**Q: Writing a cleanup script. Which Claude Tag API call deletes a Bundle? And can it lower our spend limit too?**

Both of those tasks are done in claude.ai. The Claude Tag API (beta, Claude Enterprise organizations only) manages Claude Tag in Slack, but some work stays in claude.ai, including:

- Deleting a Claude Tag Bundle
- Managing Claude Tag spend limits
- Connecting or disconnecting a Slack workspace or Enterprise Grid
- Changing your organization's Slack defaults, on the **Slack** page in Claude Tag settings
- Changing any Claude Tag setting that isn't one of the API's six settings

Plan for a person to handle these steps in claude.ai outside your script.